`/tmp/session-report.json` is the file where Anthropic's session-report skill for Claude Code puts the output of its bundled analyzer, `analyze-sessions.mjs`. In the skill's second step, Claude is told to read this file and skim six of its sections: `overall`, `by_project`, `by_subagent_type`, `by_skill`, `cache_breaks` and `top_prompts`. This reading comes before Claude copies the HTML template and edits the report.